**Q: I cloned anthropics/agent-sdk-workshop and `02-breakouts/freeform/data` has no data in it. Did my checkout break?**

Your checkout is fine. In the freeform breakout of Anthropic's Agent SDK workshop, the data directory `02-breakouts/freeform/data` ships empty on purpose. The JSON files are yours to supply: you drop them into that folder, and they feed whichever tool categories you enable. Which files you need depends on those categories. Enabling `schedule`, for instance, calls for a `calendar.json`, while `support` calls for `customers.json` and `tickets.json`. If you would rather not start from a blank folder, copy the data from another breakout that resembles your use case and edit it.